You can carry on with your own tasks while Claude operates approved apps on the same machine, provided the platform qualifies. A Mac needs macOS 15 or newer. A Windows PC qualifies when the plan is Pro, Max, or Ultra. Under those conditions, computer use in the Code tab of Claude Desktop can run in the background, limited to the apps you approved.